**Q: I've only got a person's email address. Can the Common Room plugin tell me anything about them?**

An email address is enough. The `contact-research` skill in the Common Room plugin for Claude looks a person up either by email or by name plus company. It returns the person's identity, CRM fields, scores, website visits, activity history, Spark analyses and conversation starters. Spark is one of the research sources that the plugin draws on, alongside RoomieAI.

For people who aren't in Common Room yet, the skill searches Common Room's Prospector data, and that lookup is by name and company. Phrases such as "look up [email]", "Who is [name]" or "is [name] a warm lead" trigger the skill.